The `platform` argument of the Anthropic Terraform provider (`anthropics/anthropic`) chooses where the provider manages resources. It is an optional string with four values: `anthropic`, which is the default; `aws` for Claude Platform on AWS; `google_cloud` for Claude Models on Google Cloud (Anthropic managed); and `bedrock` for Amazon Bedrock. A provider block that doesn't set the argument uses `anthropic`.

```terraform
provider "anthropic" {
  platform             = "google_cloud"
  google_cloud_project = "my-project"
  workspace_id         = "wrkspc_01..."
}
```